The federal table in `legal-clinic/references/plausibility-bands/IL.md`, from Anthropic's Claude for Law School Clinics plugin, lists a federal civil answer under Federal Rule of Civil Procedure (FRCP) 12(a) at a typical range of about 21 days after service, or 60 or 90 days if service is waived. The range is to be confirmed by service method. A motion to dismiss or other Rule 12 motion under FRCP 12(b) has the same window and is filed in lieu of the answer.